**Our company has a Claude Enterprise plan and also uses the API through Claude Console. If the Enterprise side gets approved for the Cyber Verification Program, the API side is covered too, right? It's all one company.**

No. Anthropic's Cyber Verification Program (CVP) approval belongs to the organization you applied from, and it doesn't carry over to your other organizations. Your Claude account and your Claude Console account are separate organizations, even when the same company owns both.

Before applying, work out where your security team will actually use CVP and apply from that organization. If the work runs through the API in Claude Console, the application has to come from the Claude Console organization.